**Linking an elicitation to the MCP task it belongs to**

While a task is executing in the Model Context Protocol, other messages such as elicitations may be exchanged, and each needs a tie to its originating task. The experimental tasks design of the `2025-11-25` specification makes that association consistently, whether the task wraps a tool call, a resource read or another request type. The related message places an object containing the `taskId` in its `_meta` under the key `modelcontextprotocol.io/related-task`. SEP-1686 (Tasks, 2025-10-20) defines this key; the proposal is preserved as history and omits changes made after finalization.